Ines tried to make her background follow the mouse by saving the cursor position in her click handler, but the handler never runs while she drags the cursor around the window. In a Claude Code mod, a plugin that can animate the backdrop of the Desktop app's Code tab, moving the pointer doesn't fire `ui.pointer`. Movement has to be read inside the shader, the TypeScript file that computes each pixel's color on the GPU, by looping over `pointers` and reading each one's position from `pointer.at`. For motion that should continue over time, such as a slow drift, she imports `time`, the seconds since the shader started.

```typescript
import { picture, pointers, shader, time } from 'claude-code/shader'
```

Her `ui.pointer` hook stays useful for clicks on uncovered parts of the backdrop. The `Shader` element requires Claude Code v2.1.326 or later in the Code tab.